Partial fulfilment counts as a fail, as do absent and incomplete content, and only a criterion met clearly and fully passes. The judging model reports its verdicts as a valid JSON array and nothing else, with no preamble, markdown fences or trailing text. Array elements take this form:

```
{"id": "...", "pass": true|false, "explanation": "one sentence"}
```

Both the pass standard and the reply format are set by the sample LLM-as-judge system prompt for lesson plans in the evals README of anthropics/k12-teacher-skills.